# Design note: a daily project activity table

**Goal.** Keep one table that shows how much each Claude chat project in our organization was used per day.

**Data origin.** The Claude API offers Get Chat Project Usage, reached by HTTP GET at `https://api.anthropic.com/v1/organizations/analytics/apps/chat/projects`. Access depends on two things: a Claude Enterprise plan for the organization, and an API key that has been given the `read:analytics` scope.

**Headers.** The client will send `anthropic-version: 2026-10-21`, the value in the endpoint's example request. The endpoint treats this header as optional, so including it is our choice and not a requirement.

**Response handling.** A 200 reply is a JSON object with a pair of top-level fields. The loader inserts the elements of the `data` array, each of which is an activity row for a project. It uses `next_page`, the cursor for the following page, only to drive further requests and does not store it.

**Columns.** Two fields say which project a row describes, and three measure its activity.

| Field | Meaning | Nullable |
|---|---|---|
| `project_id` | Tagged identifier, such as `claude_proj_...` | No |
| `project_name` | Name of the project | No |
| `message_count` | Messages sent on the requested day | No |
| `distinct_user_count` | Distinct users of the project | No |
| `distinct_conversation_count` | Distinct conversations | Yes, on aggregated rows where it cannot be computed |

**Refresh.** Each request passes `date` as a UTC day. Figures typically appear with a 1-day lag and may be revised by a few percent over the following days, so the loader fetches recent days again and overwrites the earlier values.